**We run production in our MES and the ERP has no work orders at all. Won't Claude for Manufacturing flood us with mismatches?**

Not once onboarding has recorded where your work orders come from. Claude for Manufacturing sets the source of production work orders to "ERP" when the `workorder` record type is present and returns this plant's work orders, and to "MES only" when the ERP holds none, which is the case at plants that run production in the MES. With "MES only" recorded, the `data-consolidate` skill takes work order identity from the MES export and reports "work orders: MES only, per the plant profile" in place of hundreds of mismatches.